**"Anthropic Console" sign-in in VS Code**

The "Anthropic Console" sign-in for Claude Code in VS Code stopped creating an API key on most setups in version 2.1.353, released December 18, 2026. The change covered most setups rather than every one. A user who wants a key created chooses a different entry, "Anthropic Console (API key)".